**Registering a SPIRE workload on a VM or bare-metal host**

Outside Kubernetes, a process that needs a SPIFFE ID for Claude API federation is identified to SPIRE by properties of its host environment. Its registration entry can match on a user ID with a host-level selector such as `unix:uid:1000`. Matching by path takes an extra step, since `discover_workload_path = true` has to be set in the agent's unix workload attestor configuration before the `unix:path` selector can be used.